**What has to be true about my org and my own access before step one of CMEK on Claude Platform on AWS?**

Three basics come first for customer-managed encryption keys (CMEK), and each lives in a different place:

| Where | Requirement |
| --- | --- |
| Organization | CMEK is turned on |
| Claude Console | You hold the **Admin** role |
| AWS account hosting the organization | You can create KMS keys and set key policies: `kms:CreateKey` and `kms:PutKeyPolicy` |

The two KMS permissions must be in the hosting account specifically. These three aren't the entire checklist: your sign-in IAM principal needs its own permissions, you need an eligible workspace, and Anthropic can refuse to attach the key without the Compliance API on and Access Transparency approval.